**Downgrading access can't fail, surely? I sent a Claude Tag Bundle a new read-only entry from PHP and got a 400 telling me to "send `repositories` too".**

It can fail when you send only one list. The Claude Tag API (beta, for Claude Enterprise organizations) returns `repository_writable` with status `400` here:

```text
read_only_repositories: the bundle grants write access to what an entry names; send `repositories` too; `details.repositories` lists each one
```

Your request carried only `read_only_repositories` (`readOnlyRepositories` in PHP), and an added entry names a repository that the Bundle can currently write to. Sending both lists, the read-only one and the `repositories` write list, makes the repository read-only. If the downgrade was a mistake, drop the entries found in `error.details.repositories`, and write access stays.